The developer of a documentation-site generator maintains a growing list of regular expressions that decide which agent actions are harmless and which need a person. The list misses cases every week.

Claude Managed Agents has a permission policy that hands this judgment to the server: `auto`, written `{"type": "auto"}`, under which the server evaluates each tool call. It is valid wherever a `permission_policy` is accepted. That means a toolset's `default_config` or a single `configs` entry, on either the built-in agent toolset or an `mcp_toolset`, and also a custom tool.

To apply it to all the enabled built-in tools:

```json
{
  "type": "agent_toolset_20260401",
  "default_config": { "enabled": true, "permission_policy": { "type": "auto" } },
  "configs": [
    { "name": "web_fetch", "enabled": false },
    { "name": "web_search", "enabled": false }
  ]
}
```

Neither toolset kind defaults to `auto`, so the developer must set it explicitly.